After a month in production, a gym chain's workout-plan service has produced thousands of agents with identical names and settings. The cause is in the TypeScript route handler: each member request defines a fresh agent and then starts a session with it.

Agents in Claude Managed Agents (beta, under `client.beta`) are persistent, reusable and versioned, so one definition serves every request. The developer should run `agents.create` once during setup, store the returned ID, and pass that ID to every later `sessions.create`. In production the create call never belongs in the request path.

```typescript
// Request path: storedAgentId and storedEnvironmentId were saved during setup
const session = await client.beta.sessions.create({
  agent: storedAgentId,
  environment_id: storedEnvironmentId,
  async_tools: { type: "enabled" },
});
```

With this change the handler only creates sessions, and the gym's single agent is referenced by ID each time a member asks for a plan.